**Cache-read share: reference values for Claude agent loops**

Cache-read share is the portion of input that an agent loop reads from the Claude prompt cache. Across a full day of real traffic, the median loop read 84% of its input from the cache, and the top 10% of loops, coding or not, read 94% or more. Deep in a task, a well-built loop pays full price on under 1% of its input. A share below about 80% is a cue to look for something breaking the cache.